**Q: Claude for commerce plugin for Claude Code: what commands does it have?**

Four, and together they take you from nothing to a tested shopping or merchant agent:

- `/scaffold-commerce-agent` interviews you about your stack and scaffolds a shopping agent, a merchant agent, or both.
- `/add-commerce-flow` adds a single flow to an agent that already exists.
- `/author-commerce-evals` builds an eval suite, including a replay gate for CI.
- `/review-commerce-agent` compares an agent you already run with the reference and converts the parts you pick.

The plugin is part of Claude for commerce, the open-source blueprint at github.com/anthropics/commerce-agents. It reads the cloned repository as its reference while it builds against your systems, and the repository README explains how to install it.